Someone using Claude's older Settings layout can also find break reminders and quiet hours, the beta time controls for Free, Pro, Max, and Ultra plans, while viewing the monthly recap. The recap lives at Settings > Reflect. Although the controls do not depend on the recap, it carries a link for them labeled "Set quiet hours and breaks".